**Q: What checks should my page generator run before it follows a file reference found in Claude eval results?**

Treat the path as data, whether it comes from an id, a `ref` or another value. A hand-written eval or hillclimb page may read, inline or link it only when it is a regular file that resolves inside the flow directory (`.claude/hillclimb/<flow>/` in the built-in layout). Reject all of the following:

- a symlink
- a path containing `..`
- an absolute path
- a URL

The rule applies to links as well as reads, so a rejected path doesn't become an `href` either. For an inputs review page, the boundary is the directory the inputs came from instead of the flow directory.